An error result, meaning error text plus `is_error: true`, is the right answer when Claude names a tab with a malformed identifier in the Claude API's browser use tool (`browser_toolset_20260801`). Malformed covers an empty string, more than 4,096 characters, control characters, and Unicode line or paragraph separators. Skip the `browser_state` block (the usual tab report) in that case. The limits apply because the API writes the call's `input.tab_id` into its confirmation: `Closed tab {tab_id}` for `close_tab` and `Switched to tab {tab_id}` for `switch_tab`.